Two values describe an MCP server to a Claude Managed Agents agent: a name such as `github` and an address such as `https://api.githubcopilot.com/mcp/`. A token is not a third value, because authentication comes from a vault attached to the session. In Go, the pair goes into a slice that is sent with the beta call creating the agent, `client.Beta.Agents.New(ctx, ...)`.

```go
servers := []anthropic.BetaManagedAgentsURLMCPServerParams{
    {Name: "github", URL: "https://api.githubcopilot.com/mcp/"},
}
```

That slice is assigned to `MCPServers` in `anthropic.BetaAgentNewParams`, written as `MCPServers: servers`.